Right after saving his bot's settings, Tunde, a university teaching assistant building a helper for his lab group, sees a request reach his server that he never sent. He wonders what it is and how to tell whether the setup worked.

The Zoom plugin's chatbot setup example, in Anthropic's knowledge-work-plugins repository, explains it. When a Team Chat bot's endpoint settings are saved in Zoom Marketplace, Zoom sends an `endpoint.url_validation` request to the Bot Endpoint URL, the address where the bot receives events. If validation succeeds, Zoom Marketplace displays a green checkmark.

The example's webhook handler routes this event to a dedicated function:

```javascript
case 'endpoint.url_validation':
  return handleUrlValidation(req, res);
```

That function replies with the `plainToken` from the request's payload and an `encryptedToken` computed from it. Tunde's next move is to look for the green checkmark.